Teachers use a lesson-prep assistant in which Claude produces a slide deck, a printable handout and an interactive exercise. While grading eval cases, the developer sees the handout and exercise on the page, but the deck appears only as something to download, and she suspects a bug.

This is how the full report viewer in the `/claude-api hillclimb` workflow behaves. Each attachment has a `kind`, which decides its display:

- `image` and `svg` render inline.
- `html` renders in a sandboxed, scrollable iframe.
- `pdf` opens in the browser's native viewer.
- `json` and `text` appear in a `<pre>` block.

All of these come with a Hide/Show toggle. Anything else, meaning the `file` kind for formats such as docx or pptx, shows as a download chip. Her PDF handout and HTML exercise therefore preview in place, while the pptx deck has to be downloaded and opened.